**If prompts aren't in the codebase with Claude Managed Agents, what exactly does a reviewer approve when we want a new one live?**

A version number. Each `agents.update` call creates an immutable version of the agent on the server, and production callers that pin a version read that number from config. Promoting a prompt means changing the config value, for example from 1 to 2, rather than editing production code. The reviewer approves that number instead of a code diff, and the change is picked up across all runners without a rebuild. Skipping the deploy has a cost: `agents.update` has no built-in approval, and unpinned callers get new prompts on their next session. That is the same tradeoff you accept with feature flags or any other config managed through an API.